**Status codes for a Zoom Team Chat webhook endpoint?**

The Zoom sample chatbots share a pattern with three outcomes, according to the Team Chat samples reference in the partner-built Zoom plugin for Claude. Success returns 200, an error whose message includes "signature" returns 401, and any other error returns 500. The Express `/webhook` handler sits inside try/catch, and caught errors are logged with `console.error`:

```javascript
app.post('/webhook', async (req, res) => {
  try {
    verifyWebhook(req);
    await handleWebhook(req.body);
    res.status(200).json({ success: true });
  } catch (error) {
    console.error('Webhook error:', error);

    if (error.message.includes('signature')) {
      return res.status(401).json({ error: 'Invalid signature' });
    }

    res.status(500).json({ error: 'Internal server error' });
  }
});
```

The 500 response body is the generic `{ error: 'Internal server error' }`.